`web_search_tool_result`, the block holding web search output in the Claude API, shows how the result of a server tool (a tool the API runs for you) is streamed. The entire block is contained in a single `content_block_start` event, and no delta events extend it afterward. Result blocks from the other server tools arrive the same way. Where a particular tool uses event names of its own, that tool's documentation page lists them.